**Q: I assume that in the Legal Clinic plugin for Claude, supervisors have no say over whether students get hands-on help or get taught. Is that right?**

No, supervisors can configure that. The Legal Clinic plugin has a skill called build-guide, which helps a clinic supervisor author a practice-area guide. That guide configures how the plugin's student-facing skills behave. One of its settings is the pedagogy posture, with three options: assist, guide or teach. The practice-area guide also covers the intake questions, the review gates and cross-plugin checks. A supervisor who wants the skills to teach students would set that posture in the guide written with build-guide.